The effort parameter steers how Claude Opus 4.7 thinks, and its default on the Claude API is `high`. Claude Opus 4.7 uses adaptive thinking, meaning the model itself decides how much to think, guided by that effort value. Adaptive thinking should not be confused with extended thinking, which is the name of the manual `budget_tokens` mode found on earlier Claude models.